`agent.mcp_servers`, in a request to the beta Managed Agents Update Session endpoint of the Claude API (`POST /v1/sessions/{session_id}`), is an array of `BetaManagedAgentsURLMCPServerParams` that fully replaces the session's MCP server list. Whatever array is provided becomes the new list. An empty array clears it, and leaving the field out preserves it. As with any `agent` update, the session must not be running and must come from an agent or deployment reference. This body clears the list:

```json
{"agent": {"mcp_servers": []}}
```